This Messages API request runs Claude Opus 5.6 at standard speed:

```json
{"model": "claude-opus-5-6", "max_tokens": 4096, "messages": [{"role": "user", "content": "..."}]}
```

Nothing in it asks for fast mode. To bring an existing fast mode request to this form, stop sending the `fast-mode-2026-02-01` beta header if it is present, and delete one parameter. In Claude Managed Agents, the same parameter sits inside the agent's `model` object (`Model` in C# and Go) and is deleted from there. That parameter is `speed`, which C# and Go capitalize as `Speed`.